**How to hold a translated conversation with Claude on one phone**

These steps apply to live translation, the feature in which Claude translates out loud between you and a person who speaks another language. Anthropic introduced it in beta on December 17, 2026.

1. Check your device and plan. The beta runs on iPhone and Android and is offered on Pro, Max, and Ultra plans.
2. Check the language. Live translation works in all 50 languages that Claude's voice mode supports.
3. Update the Claude app on your phone.
4. Start a chat.
5. Ask for help and name the other person's language. Anthropic's example is "Help me talk with someone who speaks French," and similar wording will do.
6. Tell the other person that Claude is translating. Anthropic asks users to do this.
7. Share the phone. A single device serves both of you, with Claude speaking the translation for each person.
8. Double-check anything important. Anthropic cautions that the translation can contain mistakes.

Suppose you have a Max plan and an Android phone, and you want to chat with a French-speaking neighbor. You would update the app, open a chat, make a request like the one in step 5, and let your neighbor know that Claude is doing the translating. If the two of you agree on a time to meet, confirm that detail separately before relying on it.